Last month's Claude Enterprise bill at a regional hospital network's administrative office came in higher than the one before, and the finance analyst, Ade, wants to know which factors could explain it before she asks anyone for details.

According to Anthropic's webinar on Claude Enterprise cost controls, "Controlling Cost and Maximizing Value: Guidance for Enterprise Admins," two things drive the bill: the tokens used and the model doing the work. That gives Ade two questions to take to the admin: did usage in tokens go up, and did people shift to a different model? The webinar pairs this with tools for both sides, including the analytics dashboard for tracking and model defaults and model access for control.